**Q: I just cloned anthropics/oncall-kit and found `templates/ONCALL.md` full of double curly braces. What am I supposed to do with it?**

That file in Anthropic's On-Call Kit is a template for your team's standing on-call policy. You copy it to your repo root, and each `{{...}}` placeholder gets filled during Phase 2 of `oncall-setup`, the phase called Interview. The kit's setup reads your team's past incidents, and suggestions mined from that history may appear in the file as comments. Those comments are only suggestions: a human sets every policy value. The template's header states "This file is policy: changes go by PR," so later edits go through a pull request. The kit's README labels the repository a reference implementation that is not maintained and not accepting contributions.